**Briefing: how the Wingspan plugin for Claude handles contractor payments**

*What the plugin is.* The Claude marketplace lists Wingspan as a plugin at claude.com/marketplace/plugins/wingspan. According to the listing, a user can ask Claude who they pay through Wingspan, what those contractors are owed and what is holding a payment up. The user can then onboard contractors and log payments as drafts, and a preview comes before anything is written.

*Looking payments up.* Questions about money go to the checking-payments component. It does two things: it looks up what a company owes its contractors through Wingspan, and it looks up what has happened to one particular payment. Its description lists sample questions, among them "what do we owe", "what did we pay last month" and "how much is outstanding".

*Logging payments.* New entries are the job of the creating-draft-payables component. A payable, in the plugin's usage, is a payment obligation to a contractor, and this component creates new ones in Wingspan as drafts. Requests meant for it include "log a payment", "record these payments" and "pay [name] $500 for [work]".

*The point to keep in mind.* The description of creating-draft-payables states plainly: "Nothing is paid." This matters most for the request that begins with the word "pay". A user who phrases a request as "pay [name] $500 for [work]" is served by a component whose result is a draft payable, a new obligation held in Wingspan in draft form. The contractor is not paid by that step.